Four services at a ferry operator, each in a different language, need to check why a staff member's stored OAuth login failed to renew. A developer pasted one method name into all of them, and it does not work everywhere.

Claude Managed Agents (beta) offers the same check for an `mcp_oauth` credential, an OAuth token held in a user's vault, in each SDK, but both the casing and the call chain differ by language:

| SDK | Call |
| --- | --- |
| Java | `client.beta().vaults().credentials().mcpOAuthValidate(...)` |
| PHP | `$client->beta->vaults->credentials->mcpOAuthValidate(...)` |
| Rust | `client.beta().vaults().credentials().mcp_oauth_validate(...)` |
| C# | `client.Beta.Vaults.Credentials.McpOAuthValidate(...)` |

Java and PHP share the name `mcpOAuthValidate`, Rust uses snake case, and C# capitalizes every segment. Java and Rust reach the method through chained calls with parentheses, while PHP uses arrows. The result's top-level status is `valid`, `invalid` or `unknown`.